Judging whether a prospect fits requires knowing what the user's own company sells and to whom (its ICP). Common Room's prospect skill, part of a partner-built plugin in anthropics/knowledge-work-plugins, gives Claude an order for finding this: read `Me.company` for the name, domains and summary; if it is empty, try an Organization lookup; next, run a web search; and when both of those fail, put the question to the user, at most once in a session. Plain lookups don't call for it, since it is loaded only for fit, ICP or positioning steps. The skill calls this information company context.